One service account is enough to authenticate every meeting bot a team runs, according to the Zoom plugin for Claude. Two properties make that possible. Meetings restricted to "Only Authenticated Users" accept proof from any Zoom account, whether or not it belongs to a participant; assuming otherwise is a frequent error. And with no concurrency limit, the account can generate an unlimited number of tokens. The credential in question is the Zoom Access Key, or ZAK token.